**I saved a skill in Claude Desktop and it says "Not reviewed", and I can't use it. Did it fail the security check, and do I need to rebuild it?**

It didn't fail. In Claude Desktop on third-party (3P), **Not reviewed** means that skill scanning produced no result, for example because the inference provider returned an error or you are over your token limit. The version you saved is unusable in the meantime.

After the cause is fixed, click **Retry** on the page of the skill or plugin. In Claude Desktop 20.12914.0 or later, the app also repeats the scan by itself when you open the list of skills or plugins, after a wait that grows from 10 minutes to a day.